Paying more for what is effectively the same configuration is the trap when higher effort changes nothing in a Claude model family. During an eval-driven cost search, the sign appears in telemetry: effort goes up one level, yet realized thinking tokens stay where they were. Trying still higher levels on that model would repeat the same cell of the model × effort grid at greater cost, so the search stops moving along that row and marks it exhausted. The condition is called a dead effort dial.